# Worked example: a 90-day retention period for Claude Tag sessions

An organization on the Enterprise plan uses Claude Tag, which runs Claude in Slack, and sets **Retention period for Claude Tag sessions** to 90 days. Any period of 30 days or more lets the setting delete sessions inactive for longer than that period, along with their transcripts, although some sessions are kept longer. Here is how five items fare.

**An archived thread session, inactive for 120 days.** Archived sessions are included, so it can be deleted. The same goes for a session that used a member's personal connectors.

**An inactive session still subscribed to a pull request.** If the setting deletes it, the subscription can stop without notice. Sessions following another channel or watching a published page carry the same risk.

**An inactive session still held by a self-hosted runner, with unpushed commits.** On deletion the runner stops the session and normally removes the local branch or working tree it set up for that session alone. Those commits can be lost unless the organization's `post-session` hook saves them.

**Claude's memory.** The setting doesn't delete it. The notes for each channel, the workspace notes from public channels, and the separate notes for each direct-message conversation all remain.

**A page that a deleted session published to claude.ai.** Published artifacts stay, as do chats, projects, and other sessions.

For the sessions that do get deleted, copies can linger in routine backups for a limited period before aging out. That is also true when an action in Slack or admin settings deletes Claude Tag data, in which case deletion starts at once and completes in the background.